**Q: My tool inputs already exist as Go structs. Can I derive the Claude tool's input schema from them instead of writing it out?**

Yes. With the Anthropic Go SDK, you can reflect the struct using `github.com/invopop/jsonschema`. Tag fields with `json` for the name and `jsonschema_description` for the description, then copy the reflected `Properties` and `Required` into an `anthropic.ToolInputSchemaParam`:

```go
type GetCoordinatesInput struct {
	Location string `json:"location" jsonschema_description:"The location to look up."`
}

var GetCoordinatesInputSchema = GenerateSchema[GetCoordinatesInput]()

func GenerateSchema[T any]() anthropic.ToolInputSchemaParam {
	reflector := jsonschema.Reflector{
		AllowAdditionalProperties: false,
		DoNotReference:            true,
	}
	var v T

	schema := reflector.Reflect(v)

	return anthropic.ToolInputSchemaParam{
		Properties: schema.Properties,
		Required:   schema.Required,
	}
}
```

The result goes in the `InputSchema` field of `anthropic.ToolParam`. Because the helper is generic, it can be reused for other input structs.